**Q: I've used the Admin API from Go for a while. When did Claude Code's managed settings become part of it? I also thought `sandbox_egress_restricted` existed before that release.**

A: Claude Code managed settings were added to the Admin API in version 2.12.0 of the Anthropic Go SDK (anthropic-sdk-go), released on 2026-11-19. Your memory of the error is right. Version 2.8.0 (2026-11-09) had added `sandbox_egress_restricted` to Admin API write methods, and version 2.12.0 then added it to Admin API plugin methods. Go code that calls the plugin methods on 2.12.0 or later should be ready to handle that error too.